To tell whether a repository entry counts as added in a Claude Tag API request, compare the list you are sending with a current read of the Bundle. Any entry that is absent from that same list in the read is an added one. Requests with such entries are the ones that can produce the `400` responses known as repository errors. The API is in beta and is offered only to Claude Enterprise organizations.